**Did we just lose our link? A refresh of our linked cloud account in Anthropic's Verification Portal came back with "Couldn't verify access", and nobody here remembers touching anything.**

You haven't lost it. The account stays linked in the meantime.

The message has three possible explanations. The access might have been removed, it might have been set up in a way that the Verification Portal no longer accepts, or it might never have been set up. The second and third fit a case where nobody changed anything recently.

The fix is the same for all three: grant the access again. Click **Link account** on the **Linked accounts** page, enter the same account (for Google Cloud, the project ID), run the setup shown, click **I've granted access**, and click **Verify**.